**I wrap every Claude API call in a catch-all that retries on any exception. That's the safe approach, right?**

A catch-all also resends requests that the API has rejected. The retry pattern in the Claude Cookbook's latency notebook (Python SDK) is narrower. Only three exception types qualify: `anthropic.APIStatusError`, `anthropic.APIConnectionError` and `httpx2.TransportError`. Anything else is re-raised immediately.

```python
retry = (anthropic.APIStatusError, anthropic.APIConnectionError, httpx2.TransportError)
if not isinstance(e, retry):
    raise
if not tries_left or 400 <= getattr(e, "status_code", 500) < 429:
    raise
time.sleep(10)
```

Status codes 400 to 428 mean a rejected request and are never retried. Codes of 429 and above are retried, as are connection errors, which fall back to the default of 500 when they carry no status code. The notebook makes up to three tries, 10 seconds apart, and a request with a deadline skips any retry that would not fit.